To upgrade a car-rental company's damage-note summarizer, an engineer plans a quick find-and-replace: change every "4-5" to "5-5" in the model string. The service calls Amazon Bedrock's `bedrock-runtime` endpoint, where the current string is long and ends in a date and a version.

That shortcut would leave the old tail attached. On `bedrock-runtime`, the two IDs have different shapes:

- Claude Haiku 4.5: `global.anthropic.claude-haiku-4-5-20251001-v1:0`
- Claude Haiku 5.5: `global.anthropic.claude-haiku-5-5`

The whole ID should be replaced, since the Claude Haiku 5.5 ID drops the `-20251001-v1:0` part. The leading `global.` is the piece that can vary. On this endpoint, both models accept a regional prefix in its place. These strings apply only to `bedrock-runtime`. The other Amazon Bedrock endpoint, `bedrock-mantle`, identifies Claude Haiku 5.5 as `anthropic.claude-haiku-5-5`.